Priya maintains two test suites for a tutoring service. One asks for a single number, and the other asks for written study advice. She copied the same request function into both suites without thinking about how long the replies need to be. The Claude Cookbook recipe "Building evals" (March 3, 2024) uses a different `max_tokens` value for each kind of task. Its leg-counting eval, graded by code against integer-only answers, sets `max_tokens=5`. Its open-ended eval, graded by a person reading free-form answers such as a workout plan, sets `max_tokens=2048`. With the Python `anthropic` SDK, the two calls look like this:

```python
from anthropic import Anthropic

client = Anthropic()
MODEL_NAME = "claude-opus-4-8"

# Integer-only answers, graded by code
def get_short_completion(messages):
    response = client.messages.create(model=MODEL_NAME, max_tokens=5, messages=messages)
    return response.content[0].text

# Free-form answers, graded by a human
def get_long_completion(messages):
    response = client.messages.create(model=MODEL_NAME, max_tokens=2048, messages=messages)
    return response.content[0].text
```